**Worked example: a status report ahead of a conference**

Suppose a student in a law school clinic has a status conference scheduled and needs a report for the court. The clinic uses the legal-clinic plugin from Anthropic's anthropics/claude-for-legal repository, whose `status` skill serves three needs: updating a client (`client`), briefing the professor (`internal`) and preparing a court status report (`court`). The student picks the third:

```
/legal-clinic:status court
```

Following the skill's instructions, Claude begins by loading `~/.claude/plugins/config/claude-for-legal/legal-clinic/CLAUDE.md`, which supplies the supervision style, plain-language standards and jurisdiction. It reads the case notes for the facts and drafts a formal report for a judge or clerk. Such reports are often ordered by the court or, as here, prepared in advance of a status conference.

The body has four numbered parts:

```markdown
1. Procedural history: [brief]

2. Current status: [discovery status / motion status / settlement status]

3. Outstanding matters: [what's pending]

4. Proposed next steps: [scheduling, if the court wants input]
```

Around that body, the format follows local rules. There is a caption, a signature block for the student attorney under the professor's supervision, and a certificate of service if the report is filed. A banner at the top marks the document as an AI-assisted draft and warns, "Court filings ALWAYS require professor review before filing". At the bottom, a `[VERIFY]` note directs a check of caption format, local status report requirements and service requirements against the court's current rules.

Supervision routing comes last. Court-ready drafts, like client-facing ones, usually flag.